After a reorganization, a nonprofit's systems administrator removed a Slack workspace from Claude Tag and then set it up again. The identifier she had saved now returns 404, and retrying makes no difference.

This is expected. A Claude Tag Slack workspace's `id` starts with `slws_` and does not change for as long as the workspace is set up. A workspace that is removed and set up again has a new `id`, and the old one keeps returning 404.

To find the new one, she looks the workspace up by its Slack identifier. The `anthropic_beta_claude_tag_slack_workspaces` data source in the Anthropic Terraform provider (public beta) accepts that identifier in `slack_workspace_id`:

```hcl
data "anthropic_beta_claude_tag_slack_workspaces" "lookup" {
  slack_workspace_id = "T0123ABCD"
}
```

The result holds that workspace alone, and the `id` on the returned item is the current one to save.